# How to prepare request bodies for Claude API version `2026-10-21`

Claude API version `2026-10-21` rejects several request shapes with a 400 `invalid_request_error`. Work through these steps on code that was written for version `2023-06-01`.

**1. Find the sampling parameters.** Search request builders, configuration files and saved presets for `temperature`, `top_p` and `top_k`.

**2. Delete them instead of adjusting them.** Under `2023-06-01`, the validation rule for `temperature` is a range: the value must lie between 0.0 and 1.0, and something like 1.3 draws a 400. Under `2026-10-21` no value is acceptable. The presence of any of the three parameters returns a 400, and the rule covers every model. Clamping `temperature` into the old range therefore fixes nothing on the newer version.

Some models refuse these parameters by a rule of their own, so staying on `2023-06-01` does not restore them there. This applies to Claude Opus 5.6, Claude Sonnet 5.6, Claude Opus 5.5, Claude Opus 5, Fable 5/5.1/5.2, Opus 4.8 and Opus 4.7. Claude Sonnet 5.6 can accept a default value before API version `2026-10-21`.

**3. Inspect assistant turns.** Messages hold content blocks, each with a type. On `2026-10-21`, a `document` block sitting directly in an `assistant` message returns a 400.

**4. Inspect user turns.** A `text` block whose `citations` field is non-empty is a 400 when it appears in a `user` message on `2026-10-21`.

**5. Check stored conversations too.** History that the application sends again as `messages` is part of the request, so apply steps 3 and 4 to it.